Hooks of plugins from Claude Desktop that stop running in local Code sessions of a third-party (3P) deployment have a fix: add them to the Admin Console. Since v19.56994.1 (2026-12-22), local sessions have followed the hooks and restrictions stored in the console's Claude Code settings, except where the Claude Code managed settings on a computer keep them out. The console setting that stops those plugin hooks is `allowManagedHooksOnly`.